**My manager wants a short checklist: when does it make sense to put an LLM on legal document summaries?**

Five signs point toward using a large language model (LLM) such as Claude for this work:

1. You have a high volume of documents and want them reviewed efficiently and affordably.
2. You need key metadata, such as parties or dates, extracted automatically.
3. You want summaries that are clear, concise and standardized.
4. You need precise citations in those summaries.
5. You want to streamline and expedite legal research.

Hold your project up against each item. A team facing a large due diligence review matches the first, while a team building a searchable database of legal information matches the second.